Choosing an authentication model for the Zoom MCP content tools in the partner-built Zoom plugin comes down to one documented option. Server-to-Server OAuth should not be relied on as a supported MCP auth model in this plugin, according to its zoom-mcp runbook in Anthropic's knowledge-work-plugins repository. The path that the runbook tells developers to use for running those tools is user OAuth.